If events in a Zoom Meeting SDK Electron app seem to behave at random, the listeners are the thing to inspect. One possibility is that the same listener was attached more than once; the other is that a listener was detached too early. This symptom-to-cause pairing appears in the Meeting SDK Electron 5-Minute Preflight Runbook of the partner-built Zoom plugin for Claude, as the third entry of its fast decision tree.